**How to build an NDA review Project in Claude**

A Project in Claude keeps reference documents and custom instructions in place across conversations. These steps produce one for reviewing non-disclosure agreements (NDAs).

1. **Gather the minimum materials.** Claude needs your review playbook or guidelines, a standard template that shows your preferred language, and any lists of prohibited or flagged terms. Fuller materials let Claude capture your standards more accurately.

2. **Ask Claude for two deliverables.** Upload the playbook, the template and the list of unacceptable terms. Request a review standards guide that reflects your firm's voice, tone and structure, written as a reference document for Project knowledge. Then request project instructions for the custom instructions field that direct Claude to reference the guide and apply your approach.

3. **Assemble the Project.** Create a new Project in Claude, upload the standards guide to Project knowledge, and paste the instructions into the custom instructions field. Adding your standard mutual NDA template as a comparison reference is optional.

4. **Calibrate before going live.** Take 3-5 NDAs that your associates have already reviewed and run them through the Project. Compare Claude's output with what the associates did. Wherever Claude misses nuance or applies the wrong severity level, refine the custom instructions.

5. **Repeat for the next contract type.** With the NDA workflow running, the same approach carries over to other high-volume agreements such as MSAs, vendor agreements and employee contracts. For MSAs, upload the MSA playbook and template, then ask for a separate standards guide and for project instructions to use in a new MSA Review Project.